Header-only observation is the zero-risk technique for locating history edits in production traffic on the Claude Messages API. It consists of adding one beta header and leaving `thinking.block_binding` unset:

```http
anthropic-beta: thinking-binding-controls-2026-08-01
```

The API then records the preserved-thinking check, which compares the conversation that produced each `thinking` block with the one now sent, and what the model receives stays the same. This technique finds edits but does not measure what enforcement costs. That measurement requires setting the `block_binding` field, and it belongs on a test slice of traffic.